**Federation rule for the operator: scope and audience**

The federation rule of an operator service account lets a Linked billing back end (Claude Platform, beta) call the Claude API as that account. Two of its fields need attention.

- **Scope:** Keep the default, `workspace:developer`. The back end needs it to create user profiles, check whether customers are linked, and unlink them. Don't add `org:admin`, which covers the whole Admin API.
- **Audience:** Left blank, it usually differs from the app's **Expected audience**, the `aud` value that client assertions must carry. When the two differ, the back end needs two JWTs.